"Blast radius," in Anthropic's Zero Trust for AI agents guide, measures the potential damage if something goes wrong. Two examples mark the range. An agent with read-only access to a single database has a small blast radius, whereas an agent with administrative access to cloud infrastructure has an enormous one. The guide presents the term as part of the new terminology needed to extend cybersecurity to agentic systems.